The agent MCP server picker on Claude Platform lists an MCP tunnel (research preview) only when two conditions hold: the tunnel is in the session's workspace, and it has at least one active certificate. A tunnel that misses either condition does not appear. The fix depends on which condition failed: register a CA certificate, or open the session in the workspace where the tunnel was created.